**We deploy with Kustomize and named the install `tunnel-prod`. Do the Helm fixes count?**

*Claude Enterprise MCP tunnel. The troubleshooting commands all say `mcp-tunnel`.*

They count. Installs made with Argo CD or `kubectl apply`, Kustomize included, follow the Helm instructions wherever the tool has no instructions of its own. The Helm commands assume `values.yaml` and the name `mcp-tunnel`. Since your install has another name, substitute it in each step and command, including those on linked pages. The setup log command becomes:

```bash
kubectl -n tunnel-prod logs job/tunnel-prod-setup
```

If you also have a Docker Compose install, run its commands in that install's deployment directory. All of these are defaults, and a step that says otherwise takes precedence.